**Before I add the Sumo Logic plugin to Claude, I assume an admin has to go and switch on some MCP setting first, since that kind of access is normally off. Right?**

MCP Server access is required, but it is not off to begin with. The Sumo Logic plugin for Claude needs a Sumo Logic account with MCP Server access enabled, and the plugin's marketplace listing says that this access is enabled by default. For signing in, the plugin supports OAuth 2.0 authentication. It does so with regional endpoints that are specific to your Sumo Logic deployment.